**Use this client for an AI-powered agent** is a setting on a Google OAuth client, found under **Google Auth Platform > Clients** in the Google Cloud console. It must be selected for Claude Desktop on third-party inference to use Google's Workspace MCP servers (Gmail, Drive, Calendar, Docs, Sheets, Slides, and Chat). Without it, those servers refuse Claude's requests even after the user has signed in. A client that was created earlier needs the same check.